An automation engineer defines several agents for a scripted Claude Code run. Passing the whole JSON definition on the command line has become awkward, and she would rather keep it in a file. One of her agents also has nothing to say in its prompt field, and she'd like to leave it blank.

Claude Code 2.1.281 improved the `--agents` flag on both counts. With `-p`, it accepts the path to a JSON file as well as inline JSON:

```bash
claude -p --agents agents.json
```

Here `agents.json` is her own file. The file form is tied to `-p`, and inline JSON remains accepted. The same release allows an empty `prompt`, so the agent with nothing to add can keep that field empty.